After renaming his main file, a game modder updates one path in his package description and is unsure whether that path controls what gets started. He needs to know which setting launches his local MCP server.

In an MCPB v0.4 manifest, which describes a local server bundled with its runtime, launching is configured in the `server` block. `type` is `"node"`, `"python"` or `"binary"`. `entry_point` is a relative path to the main file, but it is informational only. The launch settings live in `mcp_config`: `command` is the executable to launch, `args` is the argv array and `env` holds environment variables. He should therefore update the path in `args` too. A Node server looks like this, where `${__dirname}` is the unpacked bundle directory:

```json
"server": {
  "type": "node",
  "entry_point": "server/index.js",
  "mcp_config": {
    "command": "node",
    "args": ["${__dirname}/server/index.js"]
  }
}
```